**Doesn't the Claude API automatically hand a refused request to another model?**

*A colleague told me it reroutes on its own, so I never configured anything in our PHP app.*

It doesn't do that unless you ask. Refusal fallbacks, which retry a refused request on a different model, are opt-in on the Claude API. Without them, a refused request simply stops and no second model is tried. In the Anthropic PHP SDK you see this as `stopReason` equal to `'refusal'`. To opt in, send the beta server-side `fallbacks` parameter on `$client->beta->messages->create()`. For providers without server-side support, the SDK offers `RefusalFallbackMiddleware`, which retries `->beta->messages` calls from the client. New Claude Fable 5.2 code should opt in by default.